When Claude is partway through a task in Slack and heads in the wrong direction, or a new requirement comes up, the fix is to post another message in the same conversation. Claude takes that message and works it into what it is currently doing. This is the Claude Tag counterpart of stopping Claude Code to change a file or rewrite a prompt: a reply in the thread.